**Finding and buying cloud solutions from inside Claude**

Someone who wants to discover, evaluate and procure cloud solutions while working in Claude can look to the Claude marketplace on claude.com. One plugin there is described as connecting Claude directly to the AWS Marketplace catalog for those three steps. Its name is AWS Marketplace, and its listing sums up the purpose as "Discover, evaluate, and buy solutions for the cloud."